# Decision guide: Does your task match the Workato plugin for Claude?

The Workato plugin is listed in the plugins section of the Claude marketplace under the tagline "Automate workflows and connect your business apps." The questions below compare common needs with what its listing describes.

**Do you want to create a new automation by describing it in plain words?** According to the listing, the plugin lets users build sophisticated business process automations and deploy them, using natural language commands. The stated goal is streamlined operations.

**Do you need to run an automation recipe?** The listing says the plugin can execute enterprise automation recipes through Workato's enterprise automation platform.

**Are several business applications involved?** Managing the integrations between business applications is one of the listed capabilities.

**Is the question how a workflow is performing?** Monitoring workflow performance is also described in the listing.

**Does data need to be transformed?** The listing says users can create complex data transformations, again by way of Workato's platform.

A yes to any of these questions means the task falls within what the marketplace listing claims for the plugin. The next step is to open claude.com/marketplace/plugins/workato, where the "Add to Claude" button opens in a new tab and lets the Workato plugin be added to Claude.